**The 6-digit passkey shown on a Hardware Buddy device**

A 6-digit passkey appears on the maker's device during pairing, and the desktop asks the user to enter it. This OS pairing step is set off by the first GATT access, and it leaves the Bluetooth LE link AES-CCM-encrypted afterward. Later reconnects don't repeat the prompt, because the stored LTK (the key saved at bonding) is reused. The flow applies when a device speaking the Claude desktop apps' Hardware Buddy BLE protocol requires LE Secure Connections bonding.